The purpose of a send-to-user tool is to let a long, asynchronous Claude agent put a message in front of the user word for word while its turn keeps going. The developer defines this client-side tool, and the tool's input is the message itself. Exact delivery depends on one property of tool use: tool inputs are never summarized. A drafted reply or a code snippet that Claude Fable 5 passes to the tool therefore arrives intact, and the agent continues working after the call.